# Pull request comments: porting an STS token provider from TypeScript to Python

A teammate is rewriting an EC2 service in Python. The service authenticates to the Claude API with Workload Identity Federation (WIF), in which the Anthropic SDK exchanges an AWS STS identity token. The pull request contains these two lines, in different functions:

```python
sts = boto3.client("sts")
identityTokenProvider=get_sts_web_identity_token,
```

**Comment 1: the option name.** `identityTokenProvider` is the TypeScript spelling. The Anthropic Python SDK calls it `identity_token_provider`. The name differs in every SDK: PHP has `identityProvider`, C# has `IdentityTokenProvider`, Go has `option.WithFederationTokenProvider()`, Java has `IdentityTokenConfig`, and Rust has `.identity_token()`.

**Comment 2: the region.** `GetWebIdentityToken` is offered on regional STS endpoints only. If the STS client reports that the operation does not exist, the fix is to pin it to a region such as `us-east-1`. Please also check that our AWS SDK version includes this API. Suggested provider:

```python
def get_sts_web_identity_token() -> str:
    sts = boto3.client("sts", region_name="us-east-1")
    resp = sts.get_web_identity_token(
        Audience=["https://api.anthropic.com"],
        SigningAlgorithm="RS256",
        DurationSeconds=300,
    )
    return resp["WebIdentityToken"]
```

The function returns the string under `WebIdentityToken`, as opposed to the whole response.

**Comment 3: verify before merging.** From inside the EC2 instance, the AWS CLI can request a JWT with the same region, audience, algorithm and duration:

```bash
aws sts get-web-identity-token \
  --region us-east-1 \
  --audience "https://api.anthropic.com" \
  --signing-algorithm RS256 \
  --duration-seconds 300 \
  --query WebIdentityToken --output text
```

Exchange that JWT directly with the Claude API at `https://api.anthropic.com/v1/oauth/token` and inspect the response.